When a key pulls a plugin's `.zip` from a member's personal marketplace with the Download Plugin Version Archive endpoint of Anthropic's Plugins API for Claude Enterprise, the files arrive regardless of any logging. A trace of that access may show up on the Compliance API activity feed, naming the key used, the plugin, its version and the member. Such a trace requires that activity events are being captured for the plugin's organization, and it can still be missing under that condition. The event type is `claude_plugin_archive_accessed`.